**Q: How big is the webinar part of the Zoom Meetings API, and where can I see it all in one list?**

The partner-built Zoom plugin in Anthropic's knowledge-work-plugins GitHub repository includes an endpoint inventory at `skills/rest-api/references/meetings.md`. It groups the Zoom Meetings API's operations by tag, and the Webinars tag holds 53 operations, more than any other of the 19 tags. Reports comes next with 23.

Each path in that file is relative to the base URL `https://api.zoom.us/v2`, so `/webinars/{webinarId}` means `https://api.zoom.us/v2/webinars/{webinarId}`. The file also notes that scope names are defined per operation and are often granular, and it says to check the Zoom API Hub operation page for the exact scopes before implementation.